**Q: When a code execution text editor result in the Claude Messages API is an error, is there only a code, or can there be a message too?**

Both can be present. A `text_editor_code_execution_tool_result_error` object has an `error_code` and an optional `error_message`, which is a string or null. The code is one of `invalid_tool_input`, `unavailable`, `too_many_requests`, `execution_time_exceeded` or `file_not_found`.

```json
{
  "type": "text_editor_code_execution_tool_result_error",
  "error_code": "file_not_found",
  "error_message": null
}
```

Since `error_message` may be absent or null, branch on `error_code`. This object goes in the `content` of a `text_editor_code_execution_tool_result` block.